**Q: Tidying our team wiki, and I see links to both a "system prompt" and a "system card" for Claude Sonnet 5. Duplicates? Can I delete one?**

Keep both; the names are similar, but the documents are separate. The system prompt page, https://platform.claude.com/docs/en/release-notes/system-prompts/claude-sonnet-5, shows the system prompt that Claude Sonnet 5 uses on claude.ai and the Claude apps. The system card, https://www.anthropic.com/claude-sonnet-5-system-card, reports safety evaluations and deployment decisions for Claude Sonnet 5. They also sit on different sites, one in the Claude Platform release notes and the other on anthropic.com. To prevent the mix-up on your wiki, label the first link "prompt used in the Claude apps" and the second "safety evaluations and deployment decisions."